Passing document text through a shell command would normally require escaping, so workers in the anthropics/healthcare contracts engine supply their JSON on stdin by writing `-` after the tool name:

```
node servers/documents/src/index.mjs <tool> -
```

Putting `'<json-args>'` in place of the `-` gives the arguments inline. Either way one tool runs with no MCP session, the result arrives as JSON on stdout, and a failure produces exit code 1 plus stderr output. This is the documents server's CLI mode, whereas a bare invocation speaks MCP over stdio.